Can a different model or a new system prompt be swapped into a batch that was already sent? It cannot: the Message Batches API permits no modification after submission. The changed requests have to go into a new batch, and the original should be canceled. That cancellation might take time to apply, and the canceled batch might contain partial results for requests processed beforehand. The original is stopped through the API's cancel endpoint.